Two weeks after a records technician left a municipal court, Tomasz notices that the technician can reach Claude again. Tomasz remembers switching the account off himself in the admin portal, and nobody on his team recalls switching it back on.

A likely cause is the court's staff directory. In a Claude for government organization, an active directory entry with the same email address as a deactivated user can give that person access again.

For anyone whom the directory also lists, the fix has two parts. Tomasz ends the sign-in at the identity provider and selects **Deactivate** in the **…** menu on the user's card on the **Users** page of the organization admin portal. He also deactivates or removes the person in the directory, so that no active entry with that email address remains.